Nobody gets into the browser console of a self-hosted Claude Managed Agents server while it says that logging in isn't set up on this server. The missing piece is sign-in setup, which an administrator performs a single time. The administrator configures single sign-on including the terminal login, puts the console behind HTTPS, and registers its address with the identity provider. A successful sign-in at the console shows that the setup works.